An app that signs a person in with their Claude account receives an access token with no ability to bill, while the token for a linked customer covers only that one customer's billing. In Claude Platform OAuth (beta), `auth.claude.com` issues either token for a connection, the recorded link to your app, and adds a refresh token with `offline_access`. Together these are called the connection's OAuth tokens.